# Form or link? Choosing an MCP elicitation type for Claude

Elicitation, part of the Model Context Protocol (MCP), gives your remote MCP server two ways to ask the person using Claude for input during a tool call. A form is built by Claude from your schema. A link is opened by the person in their browser. This guide applies to MCP specification version 2026-07-28.

**Is the value secret?** Passwords, API keys and anything else secret call for a link. The MCP specification forbids secrets in a form, and Claude doesn't mask form fields on screen in a chat conversation.

**Does the value fit the allowed field types?** For input that isn't secret, a form works if its schema uses only types and string formats that the specification allows. Claude can refuse a form with anything else, including nested objects, and the tool call can then fail. In a chat conversation, Claude checks `required`, lengths, ranges, item counts, choices and string formats before sending an answer. Your server should still validate every answer it receives.

**Can your URL meet the link rules?** Before choosing a link, confirm each of these:

- The URL uses `https`.
- It carries no user name or password.
- Its host name is ASCII, and no label begins with `xn--`.
- It doesn't lead to an Anthropic site. In chat, Claude refuses claude.ai, claude.com and some other Anthropic sites.

In a chat conversation, the person sees the URL before opening it. A refused link leaves them able to decline but unable to continue.